Priya runs a two-person studio that built a plugin for turning meeting notes into project plans. Friends install it from a link she sends around, but she wants strangers to come across it while they are already working in Claude. She assumes she must first be accepted into some partner scheme.

She doesn't. The place she wants is Anthropic's directory at claude.ai/directory, the catalog of plugins and connectors that people browse inside Claude. It is open to anyone on a paid Claude plan, and no partner program stands between a developer and a submission. Priya has a paid plan, so she can go to the developer portal at claude.ai/directory/manage and begin. Submitting isn't the same as being listed, though: Anthropic checks each submission before it appears in the directory, so her plugin shows up only after that check.